An HR director uses a legal assistant tool without being a lawyer herself. She asks whether it will slow down when a step could bind the company, or simply carry on.

For non-lawyer users, the cold-start-interview skill of the `regulatory-legal` plugin in the claude-for-legal repository has Claude explain during setup that it will pause before steps with legal consequences. The skill lists signing a contract, terminating someone, sending a demand, filing something, clearing a launch and responding to a regulator.

At such a point, the explanation says, Claude will ask whether she has reviewed the step with an attorney. It will also put together a short brief so that her conversation with the attorney is fast. This applies whether or not the non-lawyer has regular attorney access, and the skill has Claude state it once instead of on every output.